Claude Cowork is connected to Google Search Console in the reporting workflow of Austin Lau, growth marketing lead at Anthropic. It pulls the data he cares about, which is queries, countries and pages, and reconciles it into a single sheet. Google's default, when data is exported manually, is one CSV per dimension, and Lau no longer builds pivot tables or combines such files by hand.